Claude Opus 5.5 at `low` effort came within about 7% of Claude Sonnet 5.5's cost per solved task on Anthropic's SWE-bench Pro subset, whose scores are not comparable to the public leaderboard. Opus 5.5 solved 87.4% for $0.12 USD per solved task. Sonnet 5.5 at `high`, its default, solved 87.6% for $0.11 USD, a solve rate inside run-to-run noise of the other. The small gap held even though each Opus 5.5 token price, including cache reads, is twice Sonnet 5.5's.